# Worked Example: Matching a Task to Postman Connector Tools

Suppose a developer keeps API work in Postman and wants a coding agent to know about it. The Claude marketplace lists a Postman connector for this, described as a way to "give API context to your coding agents." The developer adds it to Claude from the listing's "Add to Claude" link.

The developer then writes down a small cleanup job: look at an existing folder, make a new folder, add a request, revise a second request, and remove an outdated response. Each step can be paired by name with one of the connector's tools, the operations that the listing names.

1. Look at the existing folder: `getFolder`.
2. Make the new folder: `createFolder`.
3. Add a request: `createRequest`.
4. Revise the second request: `updateRequest`.
5. Remove the outdated response: `deleteResponse`.

The pairing is simple because folders, requests and responses share one pattern in this connector. Each has four tools, built from the verbs create, update, delete and get.

The job used two of the four folder tools, leaving `updateFolder` and `deleteFolder`. It also used two of the four request tools, leaving `deleteRequest` and `getRequest`. Only one response tool was needed, so `createResponse`, `updateResponse` and `getResponse` went unused. Across the three object types, the Postman connector lists twelve tools, and this job called for five of them.